"What do you use for bookkeeping?" is how Claude starts filling a tool category in Anthropic's Small Business plugin. A tool the plugin supports gets a guided connection. An unsupported one prompts an offer of `build-connector`, which tries the connector directory and falls back to Zapier, with benefit and setup time stated. An owner who refuses Zapier or has no tool gets the recipe's zero-connector path (CSV, pasted text), hears only the category that would deepen results, and moves to the next category. This ordered three-way rule, stated once with a one-line trade-off, comes from the `smb-onboard` checklist.